An auditor answered several questions about a failing export in scattered order, mentioning the error text late and a transaction hash almost as an aside. He wonders whether the team will receive that jumble as it stands.

They should not. The `tres-request-skill-update` skill of the TRES Finance plugin for Claude Code tells Claude how to write the feedback description: synthesize the user's answers into a clear, readable narrative, and "don't just dump Q&A pairs." The most important point goes first.

Concrete details stay in. The skill names tx hashes, error messages and specific steps, and gives the reason: these are what make feedback actionable. So the auditor's error text and hash belong in the description. When the feedback is positive, Claude is told to be specific about what worked and why it mattered.